**Porting our compaction check from Python to C# and PHP. `block_binding` doesn't autocomplete. Was it left out?**

It exists under a different spelling. The Claude SDKs name the thinking-binding fields by language:

| Python | Java and PHP | C# and Go |
| --- | --- | --- |
| `block_binding` | `blockBinding` | `BlockBinding` |
| `prefix_mismatch_behavior` | `prefixMismatchBehavior` | `PrefixMismatchBehavior` |
| `input_transformations` | `inputTransformations` | `InputTransformations` |

The first two belong to the request's thinking config and choose what happens when a sent-back thinking block fails the prefix check on a model with preserved thinking: `"error"` or `"drop_block"`. The third is the response array listing dropped blocks. The mismatch setting is in beta and needs the `thinking-binding-controls-2026-08-01` header, alongside `compact-2026-09-04` when you compact.